**Q: Some skills we use in Claude Code run shell commands while they load. Any way to gate those?**

Use a hook on `PreSkillShellCommand`. A hook is a handler that Claude Code executes automatically at a lifecycle event, and this event fires before a skill's injected shell command runs, while the skill is loading. The hook can block the command, which gives you a checkpoint ahead of execution.

`PreSkillShellCommand` is a standalone blocking event, distinct from `PreToolUse`, which fires before a tool call executes. When the command you want to inspect comes from a loading skill, `PreSkillShellCommand` is the event built for that moment.